**Q: If a reader only has ten seconds for an earnings update built from the earnings-analysis skill's template, where do they see whether the company beat?**

They look at the quick summary box near the top of page 1. In the report template of the earnings-analysis skill (anthropics/financial-services), that box labels the quarter BEAT, INLINE or MISS. It then shows reported, estimate and variance for two lines, revenue and adjusted earnings per share (EPS), with the variance in both dollars and percent. Three one-sentence key takeaways follow, each marked with ■.

```
Q[X] [YEAR] RESULTS: [BEAT / INLINE / MISS]

                Reported    Est      Variance
Revenue         $X,XXX      $X,XXX   +$XXX (+X%)
EPS (Adj)       $X.XX       $X.XX    +$X.XX (+X%)
```